Every morning before a fish market opens, someone has to remember to launch the agent that assembles the day's price sheet. The developer's stopgap is a timer on an old office PC, and the sheet goes missing whenever that machine is switched off overnight.

Claude Managed Agents, in beta under the header `managed-agents-2026-04-01`, has a feature for repeating work: scheduled deployments. A scheduled deployment runs an agent on a recurring cron schedule, so the timetable no longer depends on the office PC or on anyone's memory.

The agent is the same kind of resource used for interactive work, consisting of a model such as `claude-opus-5-6`, a system prompt, tools, MCP servers and skills. Managed Agents is available in beta on the Claude API, Amazon Bedrock, Claude Platform on AWS and Claude Models on Google Cloud (Anthropic managed).